# Moving a product's prompts from another LLM to Claude

A team that has powered its product with another large language model (LLM) usually arrives at Claude with a set of prompts already in hand. A prompt is the text of instructions and context that the product sends to the model. Those prompts were written with a different model in mind, so the first practical question during a switch is how to alter them for Claude.

Anthropic's answer is a tool in the Claude Console called the prompt improver. It can take prompts that were originally written for other AI models and adapt them automatically.

## Which tool fits the need

| Question | Answer |
|---|---|
| What is the situation? | A product runs on another LLM and is switching to Claude. |
| What needs to change? | The prompts that were written for the other model. |
| Which feature handles it? | The prompt improver. |
| Where is that feature found? | In the Claude Console. |
| How is the adaptation done? | Automatically, by the tool. |

## An example

Consider a developer whose customer support assistant has been running on a different provider's model. She decides to move the assistant to Claude and wonders whether she has to rework each prompt herself. She can instead turn to the prompt improver in the Claude Console and let it adapt the prompts that she wrote for the earlier model.